**The `state` parameter in User OAuth and Device Flow**

The `state` parameter is a random value that an app stores before sending a user to authorize and verifies afterward, which prevents Cross-Site Request Forgery (CSRF) attacks in OAuth flows. The OAuth best practices of the Zoom plugin say to always use it for User OAuth and Device Flow. That plugin is a partner-built Claude plugin for planning, building and debugging Zoom integrations, kept in Anthropic's knowledge-work-plugins GitHub repository.